**Keeping Managed Agents definitions under version control**

Teams that want their Managed Agents setup in a repo can give every resource its own file: agents, environments, memory stores, vaults and deployments, with a directory for each skill. The recommended way to bring the Claude API in line with those files shows a plan first and then creates or updates only what differs. The resulting IDs are recorded in `claude-lock.json`, which belongs in the commit too. The command is `ant apply`, in Anthropic's `ant` CLI version 2.18.0 or later.